The monthly invoice for a wedding-speech writing service lists a quantity of 35,000 in an unfamiliar unit. Its solo developer, who uses Claude in Microsoft Foundry, guesses that the number counts tokens or speeches.

It counts neither. The unit is the Claude Consumption Unit (CCU), a measure used solely for invoicing on Marketplace Platforms such as Claude in Microsoft Foundry and Claude Platform on AWS. Usage there is invoiced in CCUs rather than per MTok (million tokens).

One CCU has a fixed price of $0.01 USD, so 100 CCU represent $1.00 USD of fees owed. Those fees are calculated at the applicable API prices and after any discounts. To read the invoice in dollars, the developer divides by 100: 35,000 CCU represent $350.00 USD. Any discount is already reflected in that quantity and shouldn't be subtracted again.